**Developer-defined tools: who runs `create_calendar_event`**

`create_calendar_event`, the example tool in Anthropic's Claude API tool use tutorial, is defined by the developer and executed by the developer's code. Claude returns a `tool_use` block that names the tool and gives its input. The application then runs it, which in a real system would mean calling a calendar API, and sends the result back to Claude. The Python example hardcodes that result to stay self-contained:

```python
result = {"event_id": "evt_123", "status": "created"}
```